**What is the maintenance role doing in my bucket?**

*I'm new to Enterprise Frontier Safeguards and inherited an Amazon S3 setup that has this role.*

On Claude Platform, the maintenance role is the role through which Anthropic deletes objects under `slab/` and `media/` in a customer-owned bucket for Enterprise Frontier Safeguards (EFS, beta).

Timing under `slab/` follows one condition: Anthropic deletes an object only after everything in that object is past its retention period. If any part is still within retention, the whole object stays for now.

These deletes aren't permanent right away. The bucket keeps versions, so the maintenance role's delete adds a delete marker, and the lifecycle rules remove the old version at least 3 days later.